**How to use the Rill plugin**

Rill is a Claude marketplace plugin whose skills are for building and querying projects in the Rill business intelligence platform. Using it comes down to three steps.

**1. Start a local Rill Developer server if you want live access.** The plugin connects to a local Rill Developer server through MCP (Model Context Protocol). That connection provides live project status, SQL queries and data profiling. It has a firm prerequisite: the MCP integration requires a Rill Developer server running on `localhost:9009`.

**2. Work on Rill project files.** No special command is needed to bring the skills in, because they load automatically when you work on Rill project files.

**3. Invoke skills directly with a prompt.** You can also ask for a task outright. The plugin's listing suggests trying prompts like these:

- "Create a metrics view for my orders table with revenue and customer count measures"
- "Build a canvas dashboard summarizing sales by region"
- "Add an incremental model that ingests data from S3"
- "Profile the columns in my events model and suggest dimensions"

The first three ask for a Rill resource: a metrics view, a canvas dashboard and a model. The fourth asks for profiling, which is one of the things the MCP connection supplies, so check that the server is running on `localhost:9009` before trying it.